**State structure of the document-critique template**

The document-critique template in Anthropic's playground plugin models each review suggestion as an object with the fields `id`, `lineRef`, `targetText`, `suggestion`, `category`, `status` and `userComment`. The `status` value is pending, approved or rejected. A separate `state` object holds `suggestions`, `activeFilter` (initially `"all"`) and `activeSuggestionId` (initially `null`).

```javascript
const suggestions = [
  {
    id: 1,
    lineRef: "Line 3",
    targetText: "description: Creates interactive...",
    suggestion: "The description is too long. Consider shortening.",
    category: "clarity",  // clarity, completeness, performance, accessibility, ux
    status: "pending",    // pending, approved, rejected
    userComment: ""
  },
  // ... more suggestions
];

let state = {
  suggestions: [...],
  activeFilter: "all",
  activeSuggestionId: null
};
```